Code that handles the Claude Managed Agents event stream cannot assume that webhooks use the same event names, because some of them differ. One webhook name that departs from the stream's naming is `session.status_idled`. For tracking spend without polling or streaming, there is also a webhook tied to a session's `budget` (its hard cap on list cost), and that event is called `session.budget_reached`.